**Q: Need to cut off an agent in self-hosted Claude Managed Agents through Keycloak. Is it instant?**

Not always. In a Keycloak realm that accepts the deployment's workload authorization grants, every agent and subagent has its own user. To stop an agent, disable each of the users that the deployment's operator names for you.

A token that Keycloak issued before you disabled the user can keep working for 5 more minutes. The exception is an MCP server that introspects the token each time. For a server that introspects tokens, the realm needs a second client, the introspection client, with **Client authentication** on and **Standard Token Exchange** off.